**Q: Can I slow ClaudeBot down without banning it?**

You can. Anthropic supports Crawl-delay, an extension to robots.txt that limits crawling activity instead of blocking the bot. Crawl-delay is non-standard, but Anthropic supports it and respects it where appropriate. Name the bot on one line and put the delay on the next:

```
User-agent: ClaudeBot
Crawl-delay: 1
```

This differs from `Disallow: /`, which blocks the named bot from your entire website. Choose Crawl-delay when you are happy for ClaudeBot, the robot that collects content that could contribute to training Anthropic's models, to keep visiting but want less crawling activity from it.